**Two numbers in the Application log**

Grace, a junior technician at a hospital supplier, is looking into an Excel problem that a buyer hit during a Claude for M365 session. Claude for M365 does its work inside the Office app. Grace has Windows Event Viewer open at Windows Logs, Application, and she sees `EXCEL.EXE` entries near the reported time, but the event numbers mean nothing to her.

Two numbers matter here:

* **Event 1000** is a crash. The event names the faulting module.
* **Event 1002** is a hang.

If Grace finds 1000, Excel crashed, and she notes the module that the event names. If she finds 1002, Excel stopped responding. The meaning of 1002 comes from a Microsoft Q&A community answer, as Microsoft has no official page that names that event. These records exist on Windows only.